# Worked example: reaching a channel's settings in Claude Tag

Priya wants to edit the instructions Claude follows in her team's channel, and she doesn't know where the setting lives. The channel is internal to her company.

She starts by seeing what her workspace supports:

```text
@Claude !help
```

Because `!help` comes immediately after `@Claude` and matches one of the exact command words, Claude runs a fixed action and skips the normal turn it would start for a prompt. It replies with the commands it understands in her workspace. That list is worth reading, since commands can be enabled for some workspaces and not others. Priya sees `!configure` on hers.

Her first attempt is in her DM with Claude:

```text
@Claude !configure
```

The link that comes back points to the Claude Tag admin settings at https://claude.ai/admin-settings/claude-tag. A DM has no per-channel settings, so there is no Configure page to link to, and Claude offers the admin settings in its place.

Priya then sends the same command in the team channel. This time Claude replies in the thread with a link to that channel's Configure page on claude.ai. The page is where people tailor how Claude works in the channel, and editing the channel instructions is one of the things it allows.

Later she notices a **Configure** link in the footer of one of Claude's replies in the channel. It opens the same page that `!configure` linked to, so either route serves the next time she needs to change the instructions.